`ExpiresInSeconds` is the property of `FileUploadParams` that sets when a Claude Files API upload expires, in the Anthropic C# SDK (`client.Files`, 12.41.0 or later, no beta header). It takes a whole number of seconds, counted from the upload. The minimum is 3,600 (1 hour) and the maximum is 7,776,000 (90 days).

```csharp
FileMetadata temporary = await client.Files.Upload(new FileUploadParams
{
    File = new BinaryContent
    {
        Stream = File.OpenRead("doc.pdf"),
        FileName = "doc.pdf",
        ContentType = new("application/pdf"),
    },
    ExpiresInSeconds = 86400,
});
```